**`${CLAUDE_PLUGIN_ROOT}` and plugin portability**

`${CLAUDE_PLUGIN_ROOT}` is the variable that the plugin-dev plugin (Plugin Development Toolkit) recommends for portable paths in Claude Code plugins, and its skills advise using it everywhere.

```
${CLAUDE_PLUGIN_ROOT}
```

That advice is the first of three portability best practices that all of the plugin's skills emphasize. The second is to use relative paths only, and the third is to use environment variable substitution.